**Q: One of my Claude API tools has picky input formats, and I've been cramming sample calls into its description. Is there a proper place for them?**

Yes, the tool definition accepts an `input_examples` field. Consider it for complex tools: those with nested objects, optional parameters, or format-sensitive inputs. Its value is an array of example input objects, and every one must be valid against the tool's `input_schema`.

```json
{
  "name": "get_weather",
  "description": "Get the current weather in a given location",
  "input_schema": {
    "type": "object",
    "properties": {
      "location": { "type": "string" },
      "unit": { "type": "string", "enum": ["celsius", "fahrenheit"] }
    },
    "required": ["location"]
  },
  "input_examples": [
    { "location": "San Francisco, CA", "unit": "celsius" },
    { "location": "San Francisco, CA" }
  ]
}
```

The second example leaves out `unit`, which is valid because only `location` is required.